**Q: What should I have answers ready for before starting a review with the metrics-review skill?**

Prepare for four questions. During data gathering, the metrics-review skill in Anthropic's Product Management plugin tells Claude to ask which time period to review, with last week, last month and last quarter as examples. Next comes scope: which metrics to focus on, or whether to review the full product metrics suite. Claude is also instructed to ask whether there are specific targets or goals to compare against. The fourth question concerns known events that might explain changes in the numbers, such as launches, outages, marketing campaigns or seasonality.